Someone who manages plugins for a Claude Enterprise organization and wants to know how a skill or plugin fared in its scan can look in the admin area. One place is **Requests**, and the other is the **Inventory** tab or the **Plugins** page, all within **Organization settings**. These views display the outcomes of skill and plugin security scanning, which checks added skills and plugins for signs of misuse.